Picture an agent halfway through a long task, with 250,000 tokens of session history, when self-hosted Claude Managed Agents is returned from 0.20.0 to 0.16.x. If that session runs on Claude Haiku 4.5, its next turn ends it for good. The cutoff on 0.16.x and earlier releases is anything above 200,000 tokens of history. Work that is still wanted from long Claude Haiku 4.5 sessions has to be wrapped up on 0.20.0, before the return to those releases.